Diego teaches a coding bootcamp and branches one demo conversation several times to show students different solutions. In his session list the branches are hard to tell apart, since each name just echoes the original.

That comes from how `fork_session()` in the Claude Agent SDK for Python names a copy. This function copies a session's transcript into a new session, and when its `title` argument is omitted, the SDK derives a title from the original session and puts `(fork)` after it. To give each branch a distinct name, Diego passes `title` himself:

```python
from claude_agent_sdk import fork_session, list_sessions

sessions = list_sessions(directory="/path/to/project", limit=1)
if sessions:
    original = sessions[0].session_id
    fork_session(original, title="Recursive solution")
    fork_session(original, title="Iterative solution")
```

The parameter is optional and defaults to `None`.